Marisol runs IT for a logistics firm on Claude Enterprise. She keeps a spreadsheet of the Plugins in use by asking team leads each month, and it always misses the ones that employees keep for themselves.

The List Plugins endpoint of the Claude API, `GET /v1/organizations/plugins`, replaces the spreadsheet. It returns the Plugins created under the organization, newest first, and it covers both places they can live: the organization's own plugin marketplaces and members' personal plugin marketplaces. Marisol calls it with an Admin API key that has the `read:plugins` scope.

```bash
curl https://api.anthropic.com/v1/organizations/plugins \
    -H 'anthropic-version: 2026-10-21' \
    -H "Authorization: Bearer $ANTHROPIC_API_KEY"
```

The endpoint belongs to the Plugins API, which serves Claude Enterprise organizations only. Claude Platform (Claude Console) organizations and organizations with HIPAA readiness enabled cannot use it.